Given old text that occurs twice, the return value is "Error: Found 2 matches" and nothing is written. With no occurrence it is "Error: No match found". Only a single occurrence reaches `content.replace` and the write, which ends in "Successfully replaced text".

```python
with open(file_path, "r", encoding="utf-8") as f:
    content = f.read()

count = content.count(old_text)
if count == 0:
    return "Error: No match found"
elif count > 1:
    return f"Error: Found {count} matches"
else:
    new_content = content.replace(old_text, new_text)
    with open(file_path, "w", encoding="utf-8", errors="replace") as f:
        f.write(new_content)
    return "Successfully replaced text"
```

This branching is the body of `safe_replace(file_path, old_text, new_text)`, a sample Python handler for `str_replace` in the Claude API's text editor tool, `str_replace_based_edit_tool`.